**Questions and answers on presentation tools in anthropics/commerce-agents**

In Anthropic's commerce-agents repository, a shopping or merchant agent shows UI by calling presentation tools. Some are built in, and others are extensions, each a `PresentationExtension` written for a particular vertical such as travel.

*The shopping agent called `checkout`. Was the customer billed?*
No. The built-in `checkout` component only renders the cart, and it charges nothing.

*Why is `present_disclosure` missing from a shopping agent's tools?*
Registration of that component depends on `enable_disclosures`; without it, the tool is not registered. Once it is registered, `StorefrontBackend.get_disclosure` supplies what it shows.

*How does an extension reach the agent?*
A developer using `ShoppingAgent` or `MerchantAgent` passes it through `extra_presentation_tools`, and `examples/travel/api/main.py` is the place to see that done.

*Does the same argument apply on the Agent SDK or MCP paths?*
Those paths work differently. There the executor, which validates and runs tool calls, must receive the extension as `extensions`. The developer arranges this by subclassing the toolset or by passing `executor_class=`.

*Which existing extensions can serve as models?*
The repository has seven, grouped by directory:

- `examples/entertainment/api/`: `venue_map.py`, `hold_view.py`, `event_pacing.py`
- `examples/telecom/api/`: `plan_matrix.py`, `plan_mix.py`
- `examples/travel/api/`: `itinerary.py`, `occupancy.py`

*Where is this contract documented?*
The `commerce-ui-tools` skill of the commerce-builder Claude Code plugin describes it. The skill is meant to load when someone builds or reviews how a commerce agent's output reaches a frontend.